**Listing everyone who was ever in an organization**

*I need current and former members for a usage retrospective. I figured the Compliance API users endpoint returns both, like an all-time roster.*

It returns current members only. List organization users (`GET /v1/compliance/organizations/{org_uuid}/users`) includes a person only while they are an active member of that organization, and a removed user drops off immediately. You can't discover former members from it.

What they did remains reachable. The Activity Feed keeps a removed user's historical activity queryable for the full retention window, indexed by the same `user_...` ID they had as a member. If you know that ID, pass it in the feed's `actor_ids[]` filter to retrieve their events.